**Questions and answers for registered patent agents using the ip-legal cease-desist skill**

*Why does the skill care that I am a patent agent?*
The `/ip-legal:cease-desist` skill in Anthropic's claude-for-legal ip-legal plugin writes a triage memo on a cease-and-desist letter you received, and whether that memo is privileged depends on who prepared it and what it concerns. Claude reads your role from `## Who's using this` in the plugin config, checks the matter type, and inserts exactly one privilege inheritance block.

*When is my memo marked privileged?*
That happens when the matter is a patent matter before the U.S. Patent and Trademark Office (USPTO). The block, headed "Privilege (patent agent-client)," cites the federal privilege recognized in *In re Queen's University at Kingston*, 820 F.3d 1287 (Fed. Cir. 2016), for matters reasonably necessary and incident to the prosecution of patents before the USPTO. It calls the privilege narrow, says it does not extend outside USPTO practice, and sends matter-specific privilege decisions to supervising counsel.

*What if the letter concerns a trademark?*
The memo is marked "CONFIDENTIAL — NOT PRIVILEGED." The same holds for copyright, open source, trade secret, contract or any other matter outside USPTO practice, because the skill treats a patent agent's privilege as limited to patent prosecution before the USPTO. You are told to treat the memo as confidential, store it with care, bring it to counsel and let counsel mark it. It is not to be forwarded as a privileged document.

*Would marking everything privileged be safer?*
The skill says a wrong marking is harmful in either direction. Labelling an unprivileged memo as privileged "creates a discoverable admission that reads as a concession," while leaving the marking off a memo that really is privileged can waive the protection.